**Who checks the content of sampling messages?**

Checking the text, image, audio, tool use and tool result blocks in a model request or its reply is not assigned to one side alone. The server that asks for a completion and the client that obtains it are each expected to do it. The Model Context Protocol states this among the security considerations for Sampling: both parties SHOULD validate message content. It is a SHOULD-level recommendation in version `2026-07-28`, the version that deprecated Sampling and advises existing implementations to move to direct integration with LLM provider APIs.